Quick write in Claude Desktop types dictated text at the place where the user's cursor is, inside other apps on the computer. The Claude changelog entry of December 17, 2026, which announced the beta, gives email as the example: with the cursor in a draft, a user can dictate a long email right there.